**Limits on purchase data in Subtotal: For Shoppers**

Subtotal: For Shoppers, a plugin that connects Claude to a shopper's own retail purchase history, places two limits on the purchases it shows. First, an account that a brand linked under the user's email shows only the purchases that the brand received. Second, items marked sensitive are never included. Both limits are stated in the plugin's Claude marketplace listing.